`SimpleSpanProcessor(ConsoleSpanExporter())` is the processor and exporter pair that prints each OpenTelemetry span to the console. Both classes come from `opentelemetry.sdk.trace.export`. Attach the pair to a `TracerProvider` from `opentelemetry.sdk.trace` with `add_span_processor`, register the provider, and a following Anthropic Python SDK call is traced.

```python
from anthropic import Anthropic
from opentelemetry import trace
from opentelemetry.sdk.trace import TracerProvider
from opentelemetry.sdk.trace.export import ConsoleSpanExporter, SimpleSpanProcessor

provider = TracerProvider()
provider.add_span_processor(SimpleSpanProcessor(ConsoleSpanExporter()))
trace.set_tracer_provider(provider)

Anthropic().messages.create(
    model="claude-opus-5-6",
    max_tokens=1024,
    messages=[{"role": "user", "content": "Hello, Claude"}],
)
```